# Troubleshooting: an added MCP tunnel host fails calls after a domain or ID fix

**Applies to:** Claude Enterprise MCP tunnels on Docker Compose with a first host and added hosts. Research preview tunnels must be on release 3.0.0 or later.

**Situation:** An added host has the wrong `TUNNEL_DOMAIN` or `TUNNEL_ID` in its `.env` file. The remedy depends on who provides the server certificate.

## You supply the server certificate

A host with an incorrect value keeps accepting calls and fails them, so it can't be left alone.

1. Check the certificate against the correct domain. Also print the certificate names on every host and compare them with that domain:

   ```bash
   sudo openssl x509 -in data/tls.crt -noout -ext subjectAltName
   ```

2. Renew the server certificate for the correct domain if any check fails.
3. Fix `.env` on each added host that holds a wrong value. When the tunnel ID is new, store a connect token on that host too.
4. Apply the change on every host whose `.env` or token changed. Work through them singly rather than all together.

## Setup issued the server certificate

When the first host is correct and only an added host is wrong, skip the removal of the stored domain and the rerun of the setup component. Three actions on the affected host are enough:

1. Fix its `.env`.
2. Store a connect token there if the ID is new.
3. Copy the first host's certificate to that host and no other. The copy applies the change.

## Confirm the repair

With either kind of certificate, test the tunnel with a tool call afterward.